An assistant corporate secretary has last week's directors' meeting to write up, and he also needs every director to approve a routine action in writing without convening again.

The Board & Secretary module of Anthropic's Corporate Counsel Plugin (`corporate-legal`, in the claude-for-legal repository) has two skills that match these tasks. The board-minutes skill turns calendar-detected meetings into draft minutes in house format. The written-consent skill runs with this command:

```
/corporate-legal:written-consent
```

It drafts a unanimous written consent matched to precedent, using a precedent search of a consents repository, and it comes with a signatory tracker. The skill also carries a scope warning for major one-off actions, which matters if the action he is papering turns out not to be routine. Both the minutes and the consent are drafts for attorney review.